# `inferenceGatewayAuthScheme: "sso"` (deprecated)

`inferenceGatewayAuthScheme: "sso"` is a Claude Desktop gateway setting that v1.40609.0 (2026-08-27) deprecated. Its replacement uses a different key:

```
inferenceCredentialKind: "interactive"
```

The `"sso"` value was accepted until October 7, 2026, 12:00 PM Pacific Time. After the cut-off it is reported as invalid. Unless another credential field says how to sign in, the gateway connection then has no credential and inference does not start.